Either of two shift supervisors at a bottling plant may sign off a line-speed change, one from the control room and one from a tablet. The developer wants the first answer to count and the other prompt to close.

The Python reference custom tool loop for Claude Managed Agents (beta) suits this. It treats the first processed `user.tool_confirmation` event for a call as the decision, whoever sent it. Another client can approve, an earlier run of the same process can too, and an allow ends any approval prompt that is still open.

The sender goes unchecked, which carries a risk. A script that can use an API key, a Claude API access token or a self-hosted worker's cloud credentials can approve its own call in the same way. The plant's developer has to keep those credentials out of such scripts' reach. The loop needs Python 3.11+ and `anthropic` 2.19.0+.